**Telling Claude that an API is down**

When an MCP tool's outside API fails to answer, Claude needs a sentence explaining the outage and a next step, and the networking library's own exception provides neither. A developer using version 2 of the MCP Python SDK solves this by catching that exception in the tool's code and replacing it with a custom message. For a tool that lists meeting rooms through a connection named `api`, the replacement looks like this:

```python
try:
    rooms = await api.get("/rooms")
except httpx2.RequestError:
    raise ToolError(
        "The booking API isn't responding. "
        "Tell the staff member to try again later."
    )
```

The class that delivers the message is `ToolError`, imported from `mcp.server.mcpserver.exceptions`.